The compaction response is the message holding the summary after `runner.compact_before_next_turn()` takes effect in the Anthropic Python SDK tool runner, with the `compact-2026-09-04` beta. The runner yields it like any other message, but it does not count towards `max_iterations`. Its `stop_reason` is `"compaction"` and the summary sits in `message.content[0].content`. The top-level `usage.input_tokens` and `usage.output_tokens` are both 0, and the cost of the compaction is reported in `usage.iterations`.

```py
for message in runner:
    if message.stop_reason == "compaction":
        summary = message.content[0].content
        cost = message.usage.iterations
```